Two or more multi-agent programs can be under way in one Claude Managed Agents (beta) session at the same time, each as a workflow run that the server executes in the background. Meanwhile the primary thread's agent can end its turn, do other work, or look in on a run. A client that needs to track all this reads phase events, which report progress by named stage, from the session's event stream.